The value `2026-10-21` appears in a request header when Anthropic's examples retrieve an organization's Compliance Settings from the Claude API:

```bash
curl https://api.anthropic.com/v1/organizations/compliance_settings \
    -H 'anthropic-version: 2026-10-21' \
    -H "Authorization: Bearer $ANTHROPIC_API_KEY"
```

The header carrying it is `anthropic-version`. On Get Compliance Settings (`GET /v1/organizations/compliance_settings`) that header takes a string and is optional rather than required.